How a team should configure Claude Code for a large codebase depends heavily on that codebase's structure, Anthropic says. Even so, the deployments Anthropic watched succeed had things in common: someone was given ownership of managing the tool and driving adoption, the CLAUDE.md context files were kept current as models grew more capable, and the code was made navigable at scale. Anthropic's article "How Claude Code works in large codebases" presents these as its three configuration patterns from successful deployments.